Once the left mouse button has been pressed and held with `left_mouse_down`, a custom drag in the browser ends by letting the button go at some point in the viewport. The Claude beta Messages API gives that release its own browser toolset action, which acts at a viewport coordinate. The action's name is `left_mouse_up`, and the object describing its input is `BetaBrowserLeftMouseUpInput`.